**A Claude Code feature enabled through the account team**

Contacting the Anthropic account team is the step that Claude Code's changelog gives customers for enabling one enterprise feature of the coding tool. Support for it first appeared in release 2.0.68, whose entry directs readers to their account team to have it switched on. The feature in question is enterprise managed settings.